**Q: Found the skill whose name Claude Code refused. What's the fix, and do I need to restart?**

Change the name so it follows the rules: no hidden, direction-changing or blank-like characters, no `<` or `>`, and at most 256 characters. Remove the offending characters by renaming the folder or file, or by editing the `name:` line in the skill's frontmatter. If the problem is length, shorten the name.

After that, restart the Claude Code session. The exception is a file in a directory that Claude Code watches for changes, where no restart is needed.

When the skill belongs to a plugin that somebody else wrote, ask the plugin's author to rename it.